"We standardized on React two years ago, and I still click it every time Claude asks," a contractor named Tomasz complains. He wants the recurring choice made for him.

Claude Code asks such questions through its `AskUserQuestion` tool, and a `PreToolUse` hook, which runs before the tool call, can reply in his place. The tool input has an optional `answers` object that maps question text to the selected option label; a multi-select answer joins its labels with commas. The hook returns `answers` in `updatedInput` together with `permissionDecision: "allow"`, since `"allow"` alone does not skip this tool's prompt. Because `updatedInput` replaces the whole input, the original `questions` go back too:

```json
{
  "hookSpecificOutput": {
    "hookEventName": "PreToolUse",
    "permissionDecision": "allow",
    "updatedInput": {
      "questions": [{"question": "Which framework?", "header": "Framework",
        "options": [
          {"label": "React", "description": "Component library"},
          {"label": "Vue", "description": "Progressive framework"}],
        "multiSelect": false}],
      "answers": {"Which framework?": "React"}
    }
  }
}
```